**My colleague says Spellbook's engineers found Opus better than Fable at spotting contract problems. Did they?**

Jordan Weir, Senior Engineer at the legal AI company Spellbook, said the opposite. In his words, "Fable calls out more important issues, and for the issues it calls out, it calls them out far more consistently than any of the other Opus models." He added that Claude Fable 5 has a lower time to first issue, meaning it surfaces its first finding sooner, and called it "just generally a better result." Weir still rates Opus highly: he described Claude Opus 4.6 as "absolutely groundbreaking." These are his assessments from Spellbook's contract review work.